# Worked example: tracing an agent's memory write on Amazon Bedrock

A developer notices that a formatting preference appeared in a Managed Agents memory store on Amazon Bedrock and suspects session `sesn_011CZkZAtmR3yMPDzynEDxu7`. The beta List Memory Versions endpoint can confirm it. Its route is `GET /anthropic/v1/memory_stores/{memory_store_id}/memory_versions`, with the `memstore_...` ID of the store in the path.

She starts with the `session_id` filter, which returns only versions that an agent of that session wrote:

```bash
curl "https://bedrock.$AWS_REGION.amazonaws.com/anthropic/v1/memory_stores/$MEMORY_STORE_ID/memory_versions?session_id=sesn_011CZkZAtmR3yMPDzynEDxu7" \
    -H 'anthropic-version: 2026-10-21' \
    -H 'anthropic-beta: managed-agents-2026-04-01' \
    --aws-sigv4 "aws:amz:$AWS_REGION:bedrock" \
    --user "$AWS_ACCESS_KEY_ID:$AWS_SECRET_ACCESS_KEY" \
    -H "x-amz-security-token: $AWS_SESSION_TOKEN"
```

One returned version has the path `/preferences/formatting.md` and `"operation": "created"`. The `operation` field would read `modified` or `deleted` for the other two kinds of change, and the query parameter of the same name can limit a listing to any one kind. The version's author looks like this:

```json
"created_by": {
  "session_id": "sesn_011CZkZAtmR3yMPDzynEDxu7",
  "session_thread_id": "sthr_011CZkZVWa6oJjw1rgXZpnBt",
  "tool_use_id": "sevt_011CZkZHLu7fYzm1hXNPeRjv",
  "type": "session_actor"
}
```

The type `session_actor` marks a write that an agent made through a memory tool. Its `session_thread_id` names the thread whose agent issued the call, and its `tool_use_id` equals the `id` of the `agent.tool_use` event for that call.

Those two values work as filters too. Querying with `session_thread_id=sthr_011CZkZVWa6oJjw1rgXZpnBt` shows the versions written by that thread's agent. Querying with `tool_use_id=sevt_011CZkZHLu7fYzm1hXNPeRjv` returns just the version that this call appended. The `tool_use_id` filter yields a version only if the tool call appended one.